**"Only when @-mentioned" as a cost control in Claude Tag**

"Only when @-mentioned" is a value of How Claude participates, the per-channel choice for Claude Tag, which is Claude working in Slack on Team and Enterprise plans. In a channel with high volume and low value, it is the first lever for lowering spend, ahead of changing the spend limit. A channel where Claude Tag follows every message uses more budget because Claude Tag starts more working sessions on its own. Reading the channel itself isn't billed.